**Our pipeline gets exit code 1 from Claude Code's `claude plugin validate ./my-plugin --strict`. How can I tell whether it hit a real error or only a warning?**

Read the verdict line, because both outcomes exit `1`:

- `Validation failed` means the validator found an error.
- `Validation failed (--strict treats warnings as errors)` means it found a warning while `--strict` was on.

The `--strict` flag makes unrecognized fields and missing metadata, which the runtime tolerates, fail the run. Claude Code also prints each error and warning with its path, so you can see what to fix. If you pass `--profile directory` too, a failure in the checks against Anthropic's directory exits `1` as well, with a line starting `Validation failed (--profile directory`.